Code with Claude London: Extended, dated 20 May 2026, was free to attend in person, though space was limited. Anthropic made its invites to Extended to existing applicants, and it gave the demand for in-person attendance at Code with Claude as the reason. Extended was the second event, held just for independent developers and early-stage founders.